**Q: My understanding is that if the k12-lesson-plan-creation skill can't build the documents, Claude has to tell me, and can't just paste the lesson into chat without comment. Is that right?**

Yes. Anthropic's skill says that if making the documents fails entirely, Claude should say so and not silently fall back to chat. A related instruction covers lessons that have no student page. After the documents are created, Claude is to state that plainly, and the skill's sample wording is "This lesson is oral, so there's no student handout — students will work with …". Errors are also phrased in teacher language: Claude says the documents couldn't be made, not that a script failed.